The Netlify plugin is an entry in the Claude marketplace, found at claude.com/marketplace/plugins/netlify. Its listing sums up the plugin's job in one line: "Create, deploy, manage, and secure websites on Netlify." Those four verbs cover building a new site, putting it live, looking after it and protecting it, all on the Netlify platform. The listing page also carries an "Add to Claude" option, which opens in a new tab.